Two sister breweries share one batch-notes summarizer built on the Claude API, but each runs its Azure Kubernetes Service (AKS) pods in its own Microsoft Entra tenant. Their developer hoped that one registration on the Anthropic side would cover both.

It won't. In Workload Identity Federation, a federation issuer is the record that registers an Entra tenant's token issuer with Anthropic, and every federated tenant needs a separate one. Both records use discovery mode, since Entra publishes an OIDC discovery document at the tenant-specific issuer URL. For AKS pods with Entra Workload Identity and v2.0 tokens, each record has this shape, with that tenant's own ID filled in:

```json
{
  "name": "azure-prod-tenant",
  "issuer_url": "https://login.microsoftonline.com/<TENANT_ID>/v2.0",
  "jwks": { "type": "discovery" },
  "max_jwt_lifetime_seconds": 7500
}
```

The values can go into the Claude Console wizard or to the Admin API.